MagicSchool, a K-12 AI platform that uses Claude for its student-facing tools, sees its outlook as aligned with Anthropic's, according to Keanon O'Keefe, Senior Product Manager for AI Trust, Safety, and Quality. In a Q&A with Anthropic he said: "MagicSchool and Anthropic share similar values and methodologies with advancing AI and its impact on people." O'Keefe went on to say that the company focuses on creating healthy and safe AI interactions that drive meaningful value.